The Find Your Great connector gives Claude a set of read-only tools over a user's record of work. Those whose names concern work activity include `list_activities`, `get_activity_detail`, `get_project_detail`, `get_decision_detail`, `get_meeting_detail`, `get_meeting_feedback`, `get_episode_detail` and `get_feature_detail`. Those whose names concern impact include `get_impact_summary`, `get_impact_stats`, `get_impact_model` and `get_impact_feed_detail`, and there is also `get_what_you_do_summary`. They are part of the 44 tools that the Claude marketplace listing reports.